Claude Fable 5.2 and Claude Mythos 5.2 serve demanding reasoning and long-horizon agentic work, with adaptive thinking always on. Begin at `high`, the API default for the effort parameter, which already holds most of the capability gain. Move to `xhigh` for the hardest long-running coding and agentic jobs once a gain is measured, or to `medium` or `low` where evals show quality holds. Keep `max` for measuring the model's ceiling and for rare tasks where time and tokens don't matter; it is slower and costlier than `xhigh`, often for little gain.